**Tools in the Grasshopper Bank connector**

The Grasshopper Bank connector for Claude, an MCP server that links Claude to a Grasshopper Bank customer's banking data, provides six tools. Its Claude marketplace listing names them as follows:

- `accounts_list`
- `documents_list`
- `external_accounts_list`
- `products_list`
- `scheduled_transfers_list`
- `transactions_list`

Every one of the six tool names ends in `_list`.